**How many tools in the Gainsight communities plugin for Claude, and how are they organized?**

The Gainsight (Customer Communities) plugin in the Claude marketplace lists 13 tools. Sorted by the prefix of each name, they fall into three groups. Four begin with admin_, such as admin_user_overview. Six begin with analytics_, such as analytics_community_health, which makes analytics the largest group. Three begin with search_, such as search_discussions. All 13 belong to the Gainsight Community MCP, the connector that links a Gainsight Customer Community to Claude so that community managers can ask for insights in natural language.